A downloader built by a restaurant-reservation company walks through its Access Transparency log block by block and prints "request failed" for anything that goes wrong. The developer cannot tell whether her URL formatting is broken or she has simply walked past the end.

The status code separates the two in the transparency log (beta). These rules cover both hash tiles at `GET /v1/compliance/transparency_log/tile/{level}/{index}` and entry bundles at `GET /v1/compliance/transparency_log/tile/entries/{index}`:

- `400` means a malformed `level`, `index`, or partial-tile width. She fixes the path, which must follow tlog-tiles addressing.
- `404` answers a tile position beyond the current tree size.

Two other situations also produce `404`. A partial tile (suffix `.p/{width}`) can return it after the tile fills, and every transparency log endpoint returns it until the organization's log has been created.